**New to this. A teammate says we should "clean up our inputs" to cut Claude API costs. How would I put a size on that before doing the work?**

What your teammate describes is input-token hygiene: changes that remove input from requests or defer it. To size it, look at your input spend and find the share that goes to three things: reference material, tool schemas, and oversized media. Count only the part that hygiene changes would actually remove or defer. That share is the savings ceiling, the most this lever can return.

For example, a long reference document inlined in every prompt counts if you could drop or defer it. Input that has to stay in each request doesn't count toward the ceiling.